Three exits cover a gated email handler in Go: a denial, a failed send and a success. The first two return an empty `anthropic.BetaToolResultBlockParamContentUnion{}` with an error, and the third returns text with `nil`. The approval test precedes the send and has to be parallel-safe. Such a handler becomes a tool for the Claude API's beta `BetaToolRunner` through `toolrunner.NewBetaToolFromJSONSchema`.

```go
type SendEmailInput struct {
    To string `json:"to" jsonschema:"required"`
}

handler := func(ctx context.Context, input SendEmailInput) (anthropic.BetaToolResultBlockParamContentUnion, error) {
    if !approved(input.To) { // application-defined
        return anthropic.BetaToolResultBlockParamContentUnion{}, fmt.Errorf("denied by the user: %s", input.To)
    }
    if err := sendEmail(input.To); err != nil { // application-defined
        return anthropic.BetaToolResultBlockParamContentUnion{}, err
    }
    return anthropic.BetaToolResultBlockParamContentUnion{
        OfText: &anthropic.BetaTextBlockParam{Text: "sent to " + input.To},
    }, nil
}

tool, err := toolrunner.NewBetaToolFromJSONSchema("send_email", "Send an email", handler)
```